The search box is where people start whenever they need something, want something or want to do something, and AI that better understood their search motivation would have a huge opportunity for impact. That was the reasoning Bryan McCann gave in Anthropic's customer story about the company where he was CTO. He and Richard Socher had both seen, early in their careers, that large language models could re-imagine online search, and their vision produced You.com.